When a scientist wants to set the direction of a project personally, they can keep the framing of the question, along with the decision about what matters, and let an AI handle the later steps. Those steps are the literature search, the analysis plan, the analysis run, the interpretation of results and the draft write-up. AI Fluency for Scientists (beta), a Claude Academy course, calls this division of work "You at the front".